# Briefing: What single-cell-rna-qc Asks Claude to Do

**Identity.** The single-cell-rna-qc skill belongs to the Bio-Research plugin, published in Anthropic's GitHub repository anthropics/knowledge-work-plugins. It is an automated quality control (QC) workflow for single-cell RNA-seq data that follows scverse best practices and relies on MAD-based filtering (outlier detection) together with comprehensive visualizations.

**Triggers.** Claude is meant to use the skill when someone requests QC analysis, wants to remove low-quality cells or judge data quality, needs QC metrics or visualizations, asks for MAD-based filtering or outlier detection, or asks to follow scverse/scanpy best practices.

**Where the complete pipeline fits.** The skill recommends the script `scripts/qc_analysis.py` in four situations. The first is a standard QC workflow in which thresholds are adjustable and all cells receive the same filtering. The others are batch processing of several datasets, quick exploratory analysis, and a user who wants the "just works" solution.

**Invocation.** The script works out the file format by itself and loads the file accordingly, so the command differs only in the file name.

```bash
python3 scripts/qc_analysis.py input.h5ad
python3 scripts/qc_analysis.py raw_feature_bc_matrix.h5
```

The second command is the form for 10X Genomics files. Six packages are required: anndata, scanpy, scipy, matplotlib, seaborn and numpy.

**Delivery.** If the outputs are copied for the user's access, Claude should copy individual files and avoid copying the entire directory. The skill's reason is that individual files can be previewed directly by the user.